**`enabled` and `enforcement_mode` in `inference_hooks_config_updated`**

`enabled` and `enforcement_mode` are fields of the `inference_hooks_config_updated` activity, which the Claude Compliance API (`GET /v1/compliance/activities`) records when an organization's Inference hooks configuration is created or updated. `enabled` is a boolean that states whether Inference hooks enforcement is on after the change. `enforcement_mode` is a string describing what Inference hooks inspects: `prompt_and_response` means both prompts and responses, and `prompt_only` means prompts alone.